**Q: I expected semver for Anthropic's pre-built Agent Skills like `xlsx` and `pptx` in the Claude API. What do I pin to, something like 1.2.0?**

Those Skills aren't numbered that way. Agent Skills managed by Anthropic (the pre-built bundles of instructions and scripts you reference with `"type": "anthropic"`) carry versions in date format, for example `20251013`.

Anthropic publishes a new version as it updates a Skill. To keep things stable, write an exact date version in the `version` field of that Skill's entry in the Messages API `container` parameter; `"latest"` follows whatever is newest. Pass the version as a quoted string even though it looks like a number. Custom Skills that you upload use a different scheme, with generated IDs such as `skver_01AbCdEfGhIjKlMnOpQrStUv`.